**Q: Filled in the gateway settings for Claude Desktop on 3P. How do I verify it works before rollout?**

Start with **Test connection** in the configuration window of Claude Desktop on third-party (3P), which sends a test request to your LLM gateway. To try real sessions on that device, click **Apply Changes** and then **Save & Restart**. Once the app is back, send a message in the Claude tab and another in the Code tab, because both tabs send their model requests through the gateway. If either one fails, work through gateway troubleshooting. Test Auto mode checks too. If your gateway requires mutual TLS, set up the client certificate before any of this testing.